A request that needs several tool calls in a row, such as getting today's date, adding 100 days and setting a reminder, needs code that knows when to continue and when to finish. The Python project in the Claude Academy course "Claude with Amazon Bedrock" decides by the stop reason of Claude's response: looping goes on until that value is not "tool_use". The function that holds this loop, and that also gives the tool schemas to `chat`, is `run_conversation`.